Players in a text-adventure game often fire off several short lines before the narrator answers: "open the chest", then "carefully". The developer has written a helper that joins such bursts into one string, believing that roles must strictly alternate.

The helper is unnecessary. The Claude Messages API allows consecutive messages with the same role and combines them into a single turn. Each line can be stored as its own entry, as this TypeScript SDK call shows:

```typescript
const messages: Anthropic.MessageParam[] = [
  { role: "user", content: "Open the chest." },
  { role: "user", content: "Carefully." },
];

const response = await client.messages.create({
  model: "claude-opus-5-6",
  max_tokens: 16000,
  messages,
});
```

Both entries are treated as one user turn. A separate ordering rule still applies to the game's history: the first message in the array must have the role `user`.